**Why did Benchling access Claude through Amazon Bedrock?**

Security was a key reason. Life science companies trust Benchling, the biotech R&D platform, with their most valuable intellectual property: molecules and their associated data. Because Benchling is built on Amazon Web Services (AWS) infrastructure, using Claude in Amazon Bedrock kept the AI within the secure AWS environment. In Anthropic's case study, co-founder Ashu Singhal explained: "The ability to use models that stay within the AWS cloud, that are secured the same way as the rest of our product, dramatically increases our customers' trust in adopting AI."